**Does chunking stop Claude from citing a whole paragraph?**

*I read that the Claude API "chunks" documents for citations. I take that to mean every citation is stuck at one sentence, which is too short for my essays.*

Chunking sets a floor, not a ceiling. When citations are enabled, the API divides document contents into chunks that define the minimum granularity of a possible citation. With sentence chunking, which applies to plain text and PDF documents, the smallest thing Claude can cite is a single sentence. Claude can also chain multiple consecutive sentences together, so one citation can cover a paragraph or an even longer passage from your essay.